`AnthropicBedrockApiTokenCredentials` is the credentials type in the Anthropic C# SDK that carries an Amazon Bedrock bearer token, an alternative to AWS credentials. Set its `BearerToken` and `Region` properties, then pass the instance to the `AnthropicBedrockClient` constructor to get a Claude client for the `bedrock-runtime` endpoint. The code imports the `Anthropic.Bedrock` namespace.

```csharp
using Anthropic.Bedrock;

var client = new AnthropicBedrockClient(
    new AnthropicBedrockApiTokenCredentials
    {
        BearerToken = "your-bearer-token",
        Region = "us-west-2",
    }
);
```